**Keeping settings while granting missing permissions**

An admin who sees a Claude Tag permission error in Slack may be tempted to remove the Claude app and start over. Don't uninstall first. Leave the current app in place and install on top of it, which keeps the existing settings while the missing permissions are granted. A Slack workspace admin does this by re-approving the app from Claude for Slack, clicking **Add to Slack** and approving the consent screen.